**Question: I'd like to give a Claude upload a six-month lifetime, or start shorter and extend it as needed. Is either possible?**

Neither works. In the Claude Files API, the `expires_in_seconds` parameter of the Python SDK's `client.files.upload()` (SDK 0.124.0 or later, no beta header) takes a whole number of seconds from 3,600 (1 hour) to 7,776,000 (90 days), counted from the upload. Six months is beyond that ceiling, and the value can't be changed after upload.

For a file that must outlast 90 days, upload it with no expiry. It then persists until you delete it.

Expiry isn't a guaranteed-deletion control. Before relying on it for data handling, read "File expiration" in Anthropic's Files documentation. A message that references an expired file fails.